A freight dispatcher has Claude Desktop pass shipment notices on to drivers by email. After the IT administrator trimmed the permission list to the bare minimum and dropped mail reading, passing along existing messages stopped working.

In the local Microsoft 365 connector, the write scope `Mail.Send` enables three actions: sending mail, sending drafts, and forwarding mail. Two of them have an extra requirement. Sending drafts and forwarding also need a mail read scope for the pre-send checks, and any one of `Mail.Read`, `Mail.ReadWrite`, or `Mail.Read.Shared` satisfies it.

The standard read set already includes such a scope, but a custom `scope` field replaces that set: the connector requests exactly what is listed, plus `User.Read` and `offline_access`. The administrator fixes forwarding by listing `Mail.Read` (or one of the other two) next to `Mail.Send` in the entry and consenting both on the app registration.